# Pull request description: make the C# client compatible with SDK v13

**Why.** We are upgrading the `Anthropic` C# package to v13 for Claude API version `2026-10-21`. Our startup code sets an API key for the Claude API and a token for the gateway in front of it:

```csharp
AnthropicClient client = new() { ApiKey = apiKey, AuthToken = token };
```

In v12 each value went out in its own header. In v13 that line throws an `ArgumentException`, because `ApiKey`, `AuthToken` and `ClientOptions.Credentials` are alternatives and just one may be set.

**What changed.**

1. The token is now the client's only credential:

   ```csharp
   AnthropicClient client = new() { AuthToken = token };
   ```

2. The API key is no longer assigned to `ApiKey`. It is added as an `X-Api-Key` header through `ExtraHeaders`, so the gateway still gets both values.

**What did not need to change.** Several call sites copy the client with `WithOptions`, passing a modifier (the function that adjusts the options) with no credential in it. Those copies inherit the original's credential, `BaseUrl` and `ExtraHeaders`, so they keep the token, the gateway address and the `X-Api-Key` header. That holds even at the call site whose modifier returns brand-new `ClientOptions`.

**Required of the gateway team.** The gateway must strip its `Authorization` header from each request before forwarding it, as the Claude API expects one credential for each request.